Two conditions leave a subagent's full handoff in place when a multi-agent system is audited with Anthropic's single-agent-loop-kit. One is control by an outside party, such as another company, a contract or a regulator. The other is that the subagent has to hold the conversation, trading several messages with the user directly. A subagent meeting either condition gets the verdict `keep`, about which the kit says, "This is rare."